`sandbox.credentials` entries in `~/.claude/settings.json` can affect a Claude Agent SDK session even when `settingSources` (`setting_sources` in Python) excludes user settings. When the command sandbox runs, Claude Code applies the `deny` entries and keeps the `credentials.files` `mask` entries as restrictions. It uses them only to narrow what sandboxed commands can access. To disable them, remove the entries from `~/.claude/settings.json`.